**I'm new to this and curious what Claude gets when I add the Filesystem plugin. How many separate actions are there, and what are they called?**

The Filesystem extension in the Claude plugin marketplace, which lets Claude read and write files on your local filesystem, provides 14 tools. A tool here is a named operation that Claude can use. Four have names that begin with "read": `read_file`, `read_text_file`, `read_media_file` and `read_multiple_files`. Two are for writing and editing: `write_file` and `edit_file`. Five are named for directories: `create_directory`, `list_directory`, `list_directory_with_sizes`, `directory_tree` and `list_allowed_directories`. The remaining three are `move_file`, `search_files` and `get_file_info`. Together, according to the marketplace listing, the tools let Claude navigate directories, read file contents, write new files and modify existing ones.